A logistics analyst named Tunde, whose company is on Claude's Enterprise plan, opened a half-finished shipping report in Claude Desktop one morning and found that he could read it but no longer continue it. The task was an older one that had run on his own machine.

Where chat and Cowork are combined, new Cowork tasks run in the cloud, but earlier tasks that ran on a computer remain there so the person can finish them. Such a task carries a banner saying it runs only on that computer, and Claude Desktop is the place to keep working on it.

Tunde had met the Enterprise exception: these tasks open read-only once an admin turns off Cowork for the member's role or for the whole organization. Anyone expecting that change can type `/export` in the task beforehand to save a transcript.